# `--safe-mode` and `CLAUDE_CODE_SAFE_MODE` in Claude Code

`--safe-mode` is a troubleshooting flag that Claude Code added in version 2.1.169 (June 8, 2026). It starts Claude Code with all customizations disabled: CLAUDE.md, plugins, skills, hooks and MCP (Model Context Protocol) servers.

```
claude --safe-mode
```

The same release added `CLAUDE_CODE_SAFE_MODE`, an environment variable that serves the same purpose as the flag.